**Three tool types, three outcomes**

One computer use tool type is refused on every platform, a second survives on Amazon Bedrock but draws a 400 on the Claude API and Google Cloud, and a third is the only choice on those two platforms. In order, they are `computer_20250124`, `computer_20251124` and the computer toolset. This pattern describes Claude Sonnet 5.5. For desktop control with that model on the Claude API or Google Cloud, send:

```json
{"tools": [{"type": "computer_toolset_20260801"}]}
```